**Making generated SQL dependable in real applications**

Generated SQL sometimes fails with a syntax error or another execution problem. One remedy is to run each query, capture any error, and hand that error back to Claude for a fix. The Python guide "Text to SQL with Claude" in the Claude Cookbook (September 23, 2024) calls this a self-improvement loop and credits it with far greater reliability in real-world use. This helper captures the feedback, where `run_sql` executes a query:

```python
def execute_sql_with_feedback(sql):
    try:
        result = run_sql(sql)
        return True, result, "Query executed successfully."
    except Exception as e:
        return False, None, str(e)
```